**`system_:` and `send_(` in the Anthropic Ruby SDK**

`system_:` and `send_(` are names in the Anthropic Ruby SDK that carry a trailing underscore on purpose. The underscore keeps them from shadowing Ruby's own `Kernel#system` and `Kernel#send`. Both forms are used throughout Claude Managed Agents code written in Ruby. Here `system_:` appears in a call that creates an agent:

```ruby
agent = client.beta.agents.create(
  name: "Coding Assistant",
  model: :"claude-opus-5-6",
  system_: "You are a helpful coding assistant."
)
```